**How the regulatory-legal cold-start interview begins**

The Regulatory Counsel Plugin, named `regulatory-legal` in the anthropics/claude-for-legal GitHub repository, is set up through a skill called `cold-start-interview`. The skill scripts the first thing Claude says: "I'm going to watch your regulators and tell you when something moves." The opening then concedes that something moves every day, which is why Claude has to learn what matters to this particular user "so I'm not crying wolf."

The interview next follows the path that the user picked earlier. On the quick start path, Claude asks only Part 0, which covers role, practice setting and integrations, together with the scope of the watchlist, the list of regulators to monitor. All other fields go into the configuration with `[DEFAULT]` markers, among them the materiality threshold, the digest cadence and the policy library structure. On the full setup path, Claude works through the entire interview.

Both paths include Part 0, whose questions, in the skill's words, "shape how the plugin works, not what it can do." The first asks who will use the plugin day to day and offers three answers: a lawyer or legal professional (attorney, paralegal, or legal ops working under attorney oversight); a non-lawyer with attorney access (founder, business lead, contracts manager, HR or procurement, with an in-house or outside attorney to consult); or a non-lawyer without regular attorney access.

The second concerns connectors. The plugin can work with regulatory feed subscriptions, with document storage in Google Drive, SharePoint or Box, and with Slack. According to the skill, a feature whose connector is missing falls back to a manual alternative and does not fail silently.